Forty indie games share one publisher, and each gets a promo page from Claude Opus 4.6. Lined up side by side, a horror title and a cozy farming sim have the same banner, the same row of cards and the same pale theme. The developer's workaround is to shuffle sections at random in code.

Shuffling changes order without adding character. Anthropic's sample `<frontend_aesthetics>` system prompt, a snippet that steers Claude away from generic design, asks for the variety at generation time. Its avoid list includes these two items:

```text
- Predictable layouts and component patterns
- Cookie-cutter design that lacks context-specific character
```

Its closing paragraph then asks Claude for unexpected choices that fit the context, and for variation across light and dark themes, fonts and aesthetics:

```text
Interpret creatively and make unexpected choices that feel genuinely designed for the
context. Vary between light and dark themes, different fonts, different aesthetics.
```

With the snippet in the system prompt, the publisher sends each game's genre and mood along with its request.